Money fields such as `amount` arrive from the Claude Enterprise Spend Limits API as JSON strings, never as numbers. Each string counts minor units of the organization's billing currency, which for USD means cents, so `"50000"` stands for $500.00. To show dollars, parse the string as a decimal and divide by 100. Binary floating-point is best avoided for large values.